A graduate student's scoring harness compares model output with an answer key of single letters, and any extra word counts as a miss. On Claude Opus 4.5, a prefill (a final `assistant` message that Claude continues) solves this. With the Python SDK for the Claude Messages API:

```python
import anthropic

message = anthropic.Anthropic().messages.create(
    model="claude-opus-4-5-20251101",
    max_tokens=1,
    messages=[
        {
            "role": "user",
            "content": "What is Latin for ant? (A) Apoidea, (B) Rhopalocera, (C) Formicidae",
        },
        {"role": "assistant", "content": "The answer is ("},
    ],
)
```

The prefill stops right before the letter, so Claude Opus 4.5 writes the letter first. The `text` value is `C`, and `stop_reason` is `max_tokens`. One token suits a one-letter answer; longer answers need a higher `max_tokens`. Claude Opus 4.5 is deprecated on Anthropic-operated platforms, and only Claude 4.5 and earlier models accept a prefill.